Anthropic's portfolio-rebalance-review skill, in the Claude for Financial Advisors plugin, describes what Claude can read from BlackRock Advisor Center over MCP (Model Context Protocol). Portfolios and households saved there, whether the advisor built them or an earlier session did, are readable. Accounts synced from the custodian don't appear in those listings. An Advisor Center "household" is a grouping of saved portfolios, not the client household the CRM knows. As a result, a saved portfolio can be found by name, while a client household can't be resolved there.